# How to restrict a Claude Tag connector to some channels

A connector added from the **Claude's connectors** tab in Claude Tag starts with organization-wide reach. Its first credential sits in the **Access** column of the **Slack** row under **Assign access**, which gives it to every Slack workspace and channel. To narrow it, you need the **Owner** role or the **Claude Tag Admin** permission.

1. Go to **Organization settings > Claude Tag**. Under **Claude's access**, select the **Claude's connectors** tab and then the connector. Its page has two parts: **Assign access** shows where Claude can use the connector, and the **Access from** table shows every credential Claude holds for the service.
2. Under **Assign access**, open the picker in the **Access** column of the **Slack** row and clear the credential's checkbox.
3. Click **Add place** and choose a workspace or channel under **Where**.
4. Check **Credential**. The dialog fills in one of the connector's credentials, and you can change it if the connector holds more than one. Click **Add**.
5. Repeat steps 3 and 4 for each place that should keep the connector.
6. Click **Save changes**.

Add channels individually when only those channels should have the tool, because adding a workspace covers every channel in it.

Read the **Access** picker carefully before selecting anything. The connector's own credentials come first, followed by each bundle on the **Bundles** tab that holds one of its credentials. A bundle is a group of access applied together, and choosing one in the picker attaches the whole bundle at that place, with everything else it holds. These steps also don't work on a credential that a bundle holds alongside other access; **Assign access** can't move that credential on or off a place.